**I'm new to Amazon Bedrock and keep seeing "latency-optimized" next to Claude 3.5 Haiku. How much faster was that meant to be, and did the answers get worse in exchange?**

Anthropic said that enabling latency optimization let Claude 3.5 Haiku deliver up to 60% faster inference speed, and that the model became significantly faster without compromising accuracy. The 60% figure is an upper bound, and both claims are Anthropic's own. Latency-optimized inference is the faster way of serving the model in Amazon Bedrock, powered by AWS Trainium2 chips. Claude 3.5 Haiku gained support for it on December 3, 2024, in public preview.